Keeping cached context around longer adds $3 USD per million tokens written on Claude Opus 5.5 ($8 instead of $5) and $1.50 USD on Claude Sonnet 5.5 ($4 instead of $2.50), at list prices. For comparison, Opus 5.5 charges $4 for input, $20 for output, and $0.20 for a cache read, while Sonnet 5.5 charges $2, $10, and $0.10. Read prices are set per model. The higher write figure in each pair belongs to the Claude API's 1-hour prompt cache duration, and the lower to the 5-minute duration.